Where does the first `values.yaml` come from when you set up Claude Platform MCP tunnels (research preview) on Kubernetes? You export it from the chart rather than writing it from scratch:

```bash
helm show values \
  oci://us-docker.pkg.dev/anthropic-public-registry/charts/mcp-tunnel \
  --version 2.1.0 > values.yaml
```

The file now holds the default values, ready for your own settings. The OCI address in the command points to the Anthropic Helm chart, which runs the entire tunnel stack in one Deployment once installed.